What earns a place in a CLAUDE.md update? A command or workflow that turned up during analysis qualifies, as does a gotcha or non-obvious pattern spotted in the code. So do package relationships that had been unclear, testing approaches known to work, and quirks in configuration. Proposals are meant to stay targeted and genuinely useful. This guidance to Claude comes from the claude-md-improver skill, part of the CLAUDE.md Management plugin in the anthropics/claude-plugins-official repository.